**New to this. Which endpoints does the Access Transparency transparency log actually have?**

There are six, all read-only and in beta on the Claude Compliance API. Their base is `https://api.anthropic.com/v1/compliance/transparency_log/`.

| Request | What you get |
| --- | --- |
| `GET /checkpoint` | The newest signed checkpoint, stating the log's origin, size and root hash |
| `GET /keys` | The verifier key set, the public keys that sign checkpoints |
| `GET /inclusion` | An inclusion proof for a single event |
| `GET /consistency` | A consistency proof from a checkpoint you hold to the newest one |
| `GET /tile/{level}/{index}` | A tile of Merkle hashes |
| `GET /tile/entries/{index}` | An entry bundle, which holds leaf bytes |

A leaf is the serialized form of an event in the log. Endpoints and response shapes can change during the beta.